GLG's plugin for Claude has one group of tools for the user's own calls and another for the library. The call tools are My Calls, Search My Calls, Get Call Transcript and Download Call Transcript. The library tools are Search Library, Library Transcript, Download Library Transcript and Library Event Details. Each group has four tools, and each includes a search tool and a transcript download tool.